**I'm fairly new to browser automation with Claude. Is there some way to push the mouse button down and keep it held, so the drag isn't one single action?**

Yes. The Claude Messages API's browser toolset includes `left_mouse_down`, with input type `BrowserLeftMouseDownInput`. It presses the left mouse button at a viewport coordinate and holds it there. The position goes in `target`, which is a `BrowserCoordinateTarget`: an object with `type: "coordinate"` plus `x` and `y` in viewport pixels.

```json
{"target": {"type": "coordinate", "x": 150, "y": 220}}
```

To perform a custom drag, pair `left_mouse_down` with `left_mouse_up`, the tool that releases the button. The press and the release are then two separate tool calls.